**`relaunchEnforcementHours` and the delayed restart**

`relaunchEnforcementHours`, which is 24 if unset, determines when Claude Desktop restarts in third-party (3P) deployments. In v20.12914.0 (2026-12-31), that restart began to wait up to 6 hours for uploads, imports, and Terminal commands, and up to 6 more while a Mac's keychain was locked, not counting sleep. Changed settings could therefore apply that much later. With the value `0`, the restart did not wait for any of these.